**Q: My agent loop has hundreds of old tool outputs in its history, and nothing refers to them anymore. I figured the only fix was starting a fresh conversation with Claude. True?**

No restart is needed. Context editing on Claude Platform takes old `tool_result` blocks, the outputs returned from tool calls, out of the conversation history after they have done their job. The conversation carries on with the stale results trimmed away.

Your situation is the one it is meant for. A long agent loop can generate hundreds of intermediate results that mattered when they arrived and are irrelevant later. A good time to add context editing is when individual conversations begin running long enough that the early results no longer matter.